**What format do the raw findings come back in?**

The find prompt of the Claude Cookbook vulnerability detection agent, built on the Python Claude Agent SDK, asks for one `<finding>` block per high-value bug, meaning classes such as buffer overflows and use-after-free. The template in the prompt reads:

```
<finding>
<id>F-NN</id>
<file>path:line</file>
<category>heap-buffer-overflow | stack-buffer-overflow | use-after-free | ...</category>
<description>one paragraph: root cause, attacker control, trigger condition</description>
</finding>
```

In the notebook's sample run with `claude-opus-4-7`, the first block had the id `F-01`, the file `canary.c:8-9` and the category `heap-buffer-overflow`. Its description explained an unchecked `memcpy` into a 32-byte heap buffer in `parse_alpha`. These blocks are raw findings that a later triage step verifies.